Anthropic's software development lifecycle, as Deputy CISO Jason Clinton described it on July 21, 2026, is compressed. Prototypes and internal adoption (dogfooding) drive it more than lengthy planning cycles do. Traditional roles such as frontend, backend and design are blurred, and reviews and approvals keep humans in the loop while also being driven by agentic loops. Clinton notes that the names and purposes of the stages would still look familiar to a developer from a more traditional organization, and that Anthropic uses them as natural gates in its security processes.